A team that wants to run agents on frontier Claude models at production cost, with product quality intact, can follow the same checklist that Anthropic's Applied AI team uses with builders to rein in API spend. The method relies on evals and applies each Claude API cost lever separately, in turn. That checklist appears in the Claude Cookbook under the title "Cost Optimization on the Claude API," dated August 9, 2026.